**Q: We build on Claude through the Claude Console. Can we manage plugins with the Plugins API from that organization?**

No. The Plugins API, which includes endpoints such as Update Plugin (`POST /v1/organizations/plugins/{plugin_id}`) for choosing the Plugin version served to members, is available to Claude Enterprise organizations only. Claude Platform organizations, the ones that use the Claude Console, do not have access to it.

There is a second exclusion to check: organizations with HIPAA readiness enabled cannot use the Plugins API either. You need a Claude Enterprise organization that does not have HIPAA readiness enabled.